# Line-by-line commentary: fetching a histogram that Claude drew

This Python SDK script asks `claude-opus-5-6` to make an image with the Claude API's code execution tool, then brings it to the local disk through the Files API.

```python
import anthropic

client = anthropic.Anthropic()
response = client.messages.create(
    model="claude-opus-5-6",
    max_tokens=4096,
    messages=[{"role": "user", "content": "Plot a histogram of 1,000 simulated wait times and save it as waits.png"}],
    tools=[{"type": "code_execution_20250825", "name": "code_execution"}],  # A
)

for item in response.content:  # B
    if item.type == "bash_code_execution_tool_result":  # C
        if item.content.type == "bash_code_execution_result":  # D
            for block in item.content.content:  # E
                meta = client.files.retrieve_metadata(block.file_id)  # F
                data = client.files.download(block.file_id)  # G
                data.write_to_file(meta.filename)  # H
```

**A.** The tool entry is identical to the one used for a plain calculation or an uploaded file. Its `type` is the dated version, and its `name` is `code_execution`.

**B.** The content list is mixed. It alternates `server_tool_use` blocks, which record the commands Claude ran, with their tool result blocks, and Claude's text comes last. Calling `print(response.to_json())` shows all of it.

**C and D.** Two type checks narrow the list, first on the outer block and then on the object in its `content` field.

**E.** The inner `content` list holds one entry with a `file_id` per captured file. The response carries IDs rather than the files themselves. Only files that Claude saved to its output directory are listed; anything written elsewhere stays in the container.

**F.** The metadata call supplies the `filename`.

**G.** The download call supplies the content.

**H.** `write_to_file` belongs to the downloaded content and takes the name obtained in step F.